**In the Agent SDK for TypeScript, is `additionalDirectories` just the `permissions.additionalDirectories` setting under another roof? I need to know whether skills in those folders will load.**

The names match, but the behavior follows the CLI flag. The Agent SDK hands every entry of the TypeScript `additionalDirectories` option to Claude Code as `--add-dir`. The Python SDK does the same with its `add_dirs` option. Directories passed either way act exactly like flag-added directories, so they receive the same configuration-loading exceptions: skills, command files and subagents in their `.claude/` folder can load, even though most other configuration from an additional directory does not. Don't reason from the `permissions.additionalDirectories` settings key when predicting what the TypeScript SDK option does.